Storing each reply the moment it arrives is the wrong habit for async tools on the Claude Messages API. A crash while the application waits on a slow tool would leave saved tool calls unanswered, so Anthropic's Python loop appends such a reply once the waiting is over. Replies that stop for a reason other than `tool_use` or `end_turn`, such as `max_tokens` with its risk of a truncated call, are dropped and end that loop. Replies with no content are skipped as well:

```python
def add_response(content: list[ContentBlock]) -> None:
    if content:
        messages.append({"role": "assistant", "content": content})
        last_results.clear()  # the dict of results in the last user message
```

That last rule lives in the `add_response` helper.